**Scripting a workspace's lifecycle in Claude Tag: what's possible**

A script can add a Slack workspace to Claude Tag indirectly, but it can't remove one, since the beta Claude Tag API (Claude Enterprise organizations only) has no endpoint for workspace removal. Adding works for a workspace that you own and that has no Claude Tag settings record yet. Such a workspace gets set up when Claude is first used in it, or when you first ask the API to set up one of its channels. The endpoint for that request, and the only one with this effect, is Set Up Slack Channel.